`/vendor-ai-review`, a skill in the ai-governance-legal plugin of anthropics/claude-for-legal, gives Claude an order of preference for contract edits. The default is the smallest edit that achieves the playbook position, meaning the team's recorded stance on a term. A word is replaced before a phrase ("twelve (12)" → "twenty-four (24)"). A phrase is replaced before a sentence ("paid by the Buyer" → "paid and payable by the Buyer"). A subclause is restructured, for instance by adding "(a)" and "(b)" to split a compound condition, before the sentence is replaced. A sentence is replaced before the clause.